`anthropic-java`, the base dependency of the Anthropic Java SDK, stays in the build for one kind of customization and leaves it for another. A cloud platform artifact is installed next to it, at the same version:

```kotlin
implementation("com.anthropic:anthropic-java:3.27.0")
implementation("com.anthropic:anthropic-java-bedrock:3.27.0")
```

A completely custom HTTP client calls for a replacement. In that case `anthropic-java` is removed and `anthropic-java-core` takes its place:

```kotlin
implementation("com.anthropic:anthropic-java-core:3.27.0")
```